The grant-rfp-writer skill, found in Anthropic's small-business plugin, tells Claude to say plainly what the ongoing burden is after an award is won. It gives a concrete case: for a small nonprofit, quarterly narrative and financial reporting is real work, and that work has to be staffed. The guidance sits in the skill's gotchas file under dropping post-award obligations.